**Q: I wrote a SQL query and the totals feel slightly off. A colleague said the validate-data skill in Anthropic's Data Analyst plugin covers this kind of check as well as full reports. Is that right?**

A: Your colleague is right. Verifying that a SQL query's results look right is one of four situations named in the validate-data skill's description. The other three are reviewing an analysis before a stakeholder presentation, spot-checking calculations and aggregation logic, and assessing whether conclusions are actually supported by the data. The description sums up the skill as "QA an analysis before sharing -- methodology, accuracy, and bias checks." For your case, you would run `/validate-data` and supply the query together with its results.